Response two in Anthropic's Claude Messages API tool loop example closes the exchange. It follows the request that delivered the `get_weather` result "Morning fog, then sun. High of 64°F, wind 15 mph." This response from `claude-opus-5-6` has its own message `id`, exactly one `text` block, and the stop reason `end_turn`, which ends the loop.

```json
{
  "id": "msg_018gCsTGsXkYJVqYPxTgDHBU",
  "role": "assistant",
  "content": [{ "type": "text", "text": "Bring a windbreaker, sunglasses, and water." }],
  "model": "claude-opus-5-6",
  "stop_reason": "end_turn",
  "usage": { "input_tokens": 720, "output_tokens": 41 }
}
```